Three `tool_use` blocks arrive in one Claude API response, and each custom tool needs the previous one to have succeeded. Nothing obliges the application to launch them at once, because the order of execution is left to the developer. It may run the first, see it fail, and leave the other two untouched. Both unrun calls must then be answered with a `tool_result` block that sets `is_error: true`. This strategy is running the batch sequentially and stopping on the first failure.